**Claude Code Manual mode: which shell and web actions prompt?**

All three tool types prompt in Manual mode, two of them with exceptions. Bash commands need approval unless they belong to a built-in set of read-only commands. WebFetch needs approval unless the target is in a built-in set of preapproved documentation domains. WebSearch needs approval, with no comparable exception list. That explains why some shell commands and some fetches go through silently while others stop for you. These defaults describe Manual mode only, since the other permission modes change which actions ask. In auto mode, for instance, a classifier reviews actions in your place.